**Two tool calls, then `max_tokens`: what to send next**

Say Claude Sonnet 5.6 emits two `tool_use` blocks, hits `max_tokens`, and ends on a `thinking` block standing in for the unfinished work. The next Claude API request repeats that assistant message as received, final block included, and follows it with a `user` message that has two `tool_result` blocks, one per call. This is how any early-stopped response that ends in a progress update (beta) is continued.